**A week without a cost code stays a week without one**

Imagine that a script clears a claude.ai project's `cost_code` on Monday and the mistake is corrected on Friday. Claude Enterprise reports keep the usage from those days untagged, and restoring the project tag doesn't fill the gap. The request that clears a tag is an update in the beta Admin API that sets the tag key to `null`, written `None` in the Python SDK.

```python
client = anthropic.Anthropic()

client.beta.organization.apps.projects.tags.update(
    "claude_proj_01KGp4eZNug9ri4kE35RSppq",
    tags={"cost_code": None},
)
```